# Troubleshooting: Claude Code compacts at a point I didn't expect

**Symptom:** Claude Code replaces your conversation with a summary (compaction) sooner or later than you thought it would.

**First check.** Run `/context` to see how much of the context window is really in use. It prints a live breakdown by category, offers optimization suggestions, and shows which CLAUDE.md and auto memory files loaded.

**Possible cause 1: the threshold belongs to the model.** Automatic compaction has no universal trigger. Where it runs depends on the model and on your configuration, and each model has its own default auto-compact threshold. After a model change, the compaction point may differ from the one you were used to.

**Possible cause 2: a 1M model compacting near 400K.** A model with a 1 million token context window does not guarantee that a session grows to 1M before compacting. Such a session can compact well short of that, at around 400K tokens.

**Possible cause 3: a gateway alias or custom model ID.** Claude Code can assume the wrong window size when the model ID is a custom one, such as an LLM gateway alias. The window can be corrected for that gateway or custom model ID.

**Setting the trigger yourself.** To decide how full the context window gets before the automatic pass runs, give `/autocompact` a token count:

```
/autocompact 500k
```

The same command serves both directions, earlier compaction and later compaction, depending on the count you supply.